Which managed IAM policy is the smallest that lets an application run both synchronous and batch inference on Claude Platform on AWS? The application needs `CreateInference` for messages and `CreateBatchInference` for batches, and the policy in question adds `CancelBatchInference`, `DeleteBatchInference`, `CountTokens` and `CallWithBearerToken`. It also brings the `Get*` and `List*` read wildcards, which reach well beyond inference. The answer is `AnthropicInferenceAccess`.